**Q: Signed in to Google Drive for Claude Tag with a fresh account made for Claude. How does it get to our project folder?**

Share the folder with that account in Google. A Claude Tag Google connector added with Google sign-in reaches whatever the signed-in Google account can see, and a new dedicated account starts with no access.

Before you test the connector, share the relevant Drive folders with that account, and do the same for any calendars that Claude needs. Keep in mind that the connector is shared: whatever you make visible to the account, anyone in a channel where the connector is on can ask Claude to read.